The Windows Meeting SDK guide in the partner-built Zoom plugin (Anthropic's knowledge-work-plugins repository) describes three ways to find the methods that a Zoom SDK listener class must implement. One is to grep the SDK headers. Another is to read the compiler errors that appear when a method has been forgotten. The third is to open the interface header and look for methods marked `= 0`, like this one:

```cpp
virtual void onLogout() = 0;  // <-- REQUIRED (= 0)
```